**When an abstractor spots a problem in Carta Healthcare's Lighthouse, I assume engineers have to rewrite code and wait for a release?**

Not according to Anthropic's case study on Carta Healthcare. Lighthouse, Carta's platform for extracting clinical registry answers from medical records, is built around Claude's ability to understand natural language. When abstractors (the trained staff who pull those answers from records) notice an issue, the team adjusts prompts rather than rewriting code, and those changes can be tested in production the same day. The case study says this lets clinical experts improve the system directly and keeps the people who understand clinical nuance in control of how it behaves.